`cma-dispatcher preflight` runs the install checks for the Claude Managed Agents dispatcher on Kubernetes. It uses your own kubeconfig, and when checks fail it exits non-zero with one sentence per failure. `cma-dispatcher -version` prints the version and exits before loading any configuration, so it works without an environment key or a cluster. The `serve` subcommand, which runs the dispatch loop, logs that same version in its first log line.